Organization-level and role-level model access settings in Claude Enterprise reach different people. Disabling a model or capping its effort level (computation per response) for the organization affects every member, including Primary Owners, Owners, Admins, and Users. Role-level model access and effort limits affect only members whose role is set to "Custom." Anyone with the User, Admin, or Owner role can use all the models enabled for the organization, up to the organization's effort cap for each one.